**A provided argument must also appear as a header**

If an MCP `tools/call` over Streamable HTTP passes `"priority": "high"` and the tool mirrors that parameter under the name `Priority`, the client is obliged to send this header, and the server is obliged to confirm that it equals the body value:

```http
Mcp-Param-Priority: high
```

Headers of this kind get no looser treatment than standard ones like `Mcp-Method`. They are the custom headers declared with `x-mcp-header` in a tool's `inputSchema`, as defined in SEP-2243 (Model Context Protocol, created 2026-02-04), a Final proposal that does not track later protocol changes.